Everything at a furniture-moving company already lives in AWS, including the service that turns a customer's room-by-room inventory into a quote. The developer adding Claude to that service has three wishes: sign requests with the AWS credentials the service already holds, grant access with the permission system the team already uses, and see the charges arrive through AWS. She also wants Anthropic itself to run the model service.

Claude Platform on AWS covers all of this. It is Anthropic-operated access to the Claude Developer Platform through AWS infrastructure. Requests are authenticated with SigV4, meaning they are signed with AWS credentials. AWS IAM controls who has access, and billing runs through AWS Marketplace. The client needs an AWS region and a Claude workspace ID, given as constructor arguments or as `AWS_REGION` and `ANTHROPIC_AWS_WORKSPACE_ID`. This offering is distinct from Amazon Bedrock, where AWS operates the service.